**Small, medium, large or extreme**

Four rough levels, small, medium, large and extreme, are used to estimate how much material a subpoena would pull in. The estimate sits beside a look at which custodians, which systems and what time period are involved. Cost is weighed as well: a company responding as a third party may be able to shift costs, though only the researched procedural rule can confirm it. Together these form the burden analysis that Anthropic's `subpoena-triage` skill, in the claude-for-legal repository's litigation-legal plugin, applies to a served subpoena.